**Q: I sent `starting_at=2026-09-01T09:45:00Z` to the Claude analytics usage endpoint, and the row came back starting at 09:00. Why doesn't it echo my timestamp?**

A row's `starting_at` describes the period that the row covers, not your input. In the response of `GET /v1/organizations/analytics/usage` (in beta), it is the inclusive start of that period, given as an RFC 3339 UTC timestamp, and it is determined in one of two ways:

- With `time_bucket_width` set, it is the start of the row's time bucket.
- Without a time bucket, it is your requested `starting_at` rounded down to the hour.

Your request had no bucket, so 09:45 became `2026-09-01T09:00:00Z`; unbucketed reports cover whole hours. The row's `ending_at` is exclusive, and without a bucket it is rounded down to the hour too.